For a museum audio-guide writer, a developer has tested a newer Claude model and settled on a revised system prompt, a different effort level and a new second model for the agent to consult. His rollout plan lists several separate requests, the first of which passes only the model's name.

Claude Managed Agents (beta) handles this in a single agent update. He sends `model` as an object that contains the new model's ID together with every setting he chose, such as `effort`, `speed` or `inference_geo`. Moving to a new model replaces the whole `model` value, so a setting that he omits is reset.

The prompt changes belong in that same update, as does the change to the advisor, which is the second model that the agent consults. The advisor and the new model must be a valid pair after the update, or the API returns a 400 error.